**Terraform tells me that our federation rule's workspaces changed. Where do I find the person responsible?**

Use the Compliance API. It records each time someone disables or enables a federation rule in a workspace outside Terraform, along with who made the change.

That record matters most when a rule is enabled in an extra workspace. The Anthropic Terraform provider shows that change only in `terraform plan -refresh-only`, and once the next `terraform apply` saves the new `workspace_ids` list in state, no later plan shows it. For the opposite case, a rule disabled in a workspace that an `anthropic_federation_rule_workspace` names, the next plan shows the change and the next apply enables the rule again.